**Felt Maps: geospatial analysis from Claude**

Felt Maps is a plugin on the Claude marketplace, found at claude.com/marketplace/plugins/felt-maps. Its tagline is "Map and analyze your geospatial data." The listing describes Felt as a modern GIS (geographic information system) platform for creating, analyzing and sharing interactive maps. Claude works with that platform through the Felt MCP (Model Context Protocol) server, which supplies the tools Claude calls.

According to the listing, the Felt MCP server lets Claude run geospatial analysis end-to-end. One part of that work is querying. Claude can run spatial SQL, meaning SQL that works with geographic data, against connected databases and storage. Five systems are named: Databricks, Snowflake, BigQuery, PostgreSQL and S3.

A second part is building the map itself. Claude can build map layers and style them with Felt Style Language, abbreviated FSL. It can also upload files, manage annotations such as pins and polygons, and share maps.

The third part concerns data that a user does not already hold. Felt maintains a curated library of public datasets, and the server lets Claude draw on it. The listing names four subject areas for the library: boundaries, demographics, infrastructure and climate.

Taken together, the listing describes three ways data can reach a Felt map through Claude: from connected databases and storage, from uploaded files, and from Felt's public library.